**Should my app run every custom tool call it receives?**

*I thought permission policies were only for Anthropic's built-in tools and MCP, so my handler executes any custom tool call that comes in. Fine?*

That assumption needs correcting. Permission policies in Claude Managed Agents (beta) control which tool calls can run across the agent toolset, MCP toolsets and custom tools. What makes custom tools different is who executes them: your application runs them itself. Your handler should therefore check each custom tool call's outcome before it runs the tool. Custom tools default to `always_allow` in the API, so calls run without a check until you choose another policy. Under `auto`, for example, the server determines whether to allow a call, deny it, or ask you.